# Briefing for firms evaluating Claude for Financial Advisors

**Subject.** Claude for Financial Advisors is Anthropic's plugin of advisor workflows for Claude Cowork. Installation takes two commands, run in this order:

```
claude plugin marketplace add anthropics/claude-for-financial-advisors
claude plugin install claude-for-financial-advisors
```

The points below summarize Anthropic's disclosure for the plugin.

**Provider.** Anthropic calls itself a technology provider only. It states that it neither acts as nor holds itself out as an investment adviser, broker-dealer, bank, lender, fiduciary, insurance intermediary, payment services provider or other regulated financial services provider.

**Reliability of outputs.** AI generates the outputs in response to user prompts, and they may contain errors, omissions, inaccuracies, incomplete information or outdated information. Independent review is mandatory. An output may not be relied upon as the sole basis for an investment, trading, lending, underwriting, compliance, supervisory or customer-related decision.

**Status of outputs.** None constitutes investment, legal, tax, accounting, regulatory, compliance or other professional advice. None is a recommendation, a suitability or fiduciary determination, a credit or underwriting decision, or an offer or solicitation.

**Responsibility.** Users remain solely responsible for all investment decisions, client communications, supervisory review and recordkeeping, and for compliance with applicable laws, regulations and firm policies. Anthropic does not monitor, supervise or assess whether actions taken on the basis of outputs are suitable, legal, appropriate or compliant.

**Distribution.** Outputs are not intended to go directly to clients, investors or the public without any review and approval that the user's firm requires.

**Third-party material.** Content obtained from third-party providers stays subject to the applicable third-party terms and restrictions.